**Before I build it: summarizing early messages while resending the latest ones untouched works on any Claude model with a plain request, correct?**

Not with a plain request, and not on every model. That pattern is keep-tail compaction, a beta feature of the Messages API that only select models support, and it requires the beta `compact-2026-09-04`. Send it on the request that produces the summary and on the request that continues from it. In the Python SDK, the summarizing call looks like this, where `older` holds only the messages before your cut point:

```python
summary = client.beta.messages.create(
    model="claude-opus-5-6",
    max_tokens=16000,
    betas=["compact-2026-09-04"],
    messages=older,
    compaction={"type": "summarize"},
)
```

The supported models differ by platform, so confirm that yours is listed for the place you call Claude from.